The check printed `at capacity`, and now an extra container is sitting on the host that serves a music school's lesson-planning assistant. The developer wants to know what went wrong and to get rid of it.

That container is the second tunnel client, started while switching an MCP tunnel in Claude Enterprise to a new connect token on Docker Compose. Earlier in the switch, its container ID was captured like this:

```bash
OLD=$(docker compose ps -aq tunnel-client)
docker compose up -d --no-deps --no-recreate --scale tunnel-client=2 tunnel-client
NEW=$(docker compose ps -aq tunnel-client | grep -v "$OLD")
```

She reads the cause first and removes the container second:

```bash
docker logs "$NEW"
docker rm -f "$NEW"
```

Both commands belong in the shell where the switch ran, since `$NEW` is set there. The old tunnel client keeps serving meanwhile, but it reads the stored token if it restarts.